Reading the Compliance API Activity Feed and checking a self-hosted sandbox's pending work take different permissions on Claude Platform on AWS. Pending work is listed by `GET /v1/environments/{id}/work`, which reached the platform on June 10, 2026, and the IAM action behind it is `GetEnvironment`. The feed, at `GET /v1/compliance/activities`, arrived a day earlier, on June 9, 2026, and needs the IAM action `ListComplianceActivities`.